**Which key protects Transcripts and Safety Cases?**

*Q: My understanding is that the customer-managed key on our Claude Platform workspace encrypts everything Anthropic writes to our bucket. Correct?*

Not everything. When a workspace uses customer-owned storage together with a customer-managed key (CMEK), the keys involved depend on the type of data. Transcripts and Safety Cases in your bucket are encrypted by the bucket's key alone, meaning the key created with the bucket. The customer-managed key attached to the workspace isn't applied to them. Sealed Safety Data is handled differently: Anthropic encrypts it under the customer-managed key before writing it, and your storage service then encrypts the stored object under the bucket's key.